**How a Zoom app goes live**

Going live is the last of five steps for a Zoom app, and it follows approval. To reach that point, the developer first completes the app configuration, then submits the app for review and addresses the feedback. The Marketplace reference of the partner-built Zoom plugin for Claude, in Anthropic's `knowledge-work-plugins` GitHub repository, gives this order as the way to publish an app to the Zoom App Marketplace.